The Memory Stores API of Claude Managed Agents for Amazon Bedrock is a beta API whose endpoints all sit under one path prefix. It covers three kinds of resource: memory stores, the memories kept inside a store, and memory versions. Memories and memory versions are addressed beneath the ID of the store that they belong to.

```
/anthropic/v1/memory_stores
/anthropic/v1/memory_stores/{memory_store_id}/memories
/anthropic/v1/memory_stores/{memory_store_id}/memory_versions
```